`RemoveTools(tool)` takes a tool away from the Go SDK's beta tool runner while a run is under way, and `AddTools(tool)` does the reverse by making a tool available mid-run. The runner, `BetaToolRunner`, automates tool use loops on the Claude API. Both methods come with a condition, which is that `Betas` includes `anthropic.AnthropicBetaInlineTools2026_09_15`.

```go
runner.AddTools(tool)
runner.RemoveTools(tool)
```